**`retries_taken` and the retry count header in the Anthropic Python SDK**

`retries_taken` was added to the raw response class of the Anthropic Python SDK in version 0.33.0 on 2024-08-09, exposing the retries taken for a request. Version 0.35.0, released on 2024-10-04, made two related client changes: the client began sending a retry count header, and it allowed that header to be overridden.